A wind farm operator is writing instructions for an agent that reviews turbine maintenance records, and the developer must state where the records sit on disk. She uploaded them through the Files API and attached them to a session in Claude Managed Agents (beta), but she is unsure what location to quote.

The location can be computed before the session starts. The `mount_path` given for a file is appended to the session's uploads directory, `/mnt/session/uploads/`. In this Python SDK resource entry, `file` is the uploaded file:

```python
{"type": "file", "file_id": file.id, "mount_path": "/data.csv"}
```

Inside the sandbox, the agent reads that file at `/mnt/session/uploads/data.csv`, so this longer path belongs in her instructions. A `mount_path` of `/turbines.json` would likewise resolve to `/mnt/session/uploads/turbines.json`. On Amazon Bedrock, sessions receive files without the Files API.